Priya runs a two-person studio that builds booking sites for small hotels. She is tired of mockups that exist only as pictures, because her developer has to recreate each one by hand. She wants a place where an AI assistant can look at her designs and also change them.

The Wonder plugin, listed in the Claude marketplace, is made for this kind of work. Its one-line description reads: "Create and edit designs with Claude on a canvas where every design is real code." The canvas is open to Claude in both directions, since Claude can read what is on it and write to it. For Priya, that means one surface holds the design she is shaping and the code behind it. To start, she opens Wonder's marketplace page and selects "Add to Claude", a link that opens in a new tab.